**The `matcher` field in Claude Agent SDK hooks**

`matcher` is an optional string on a hook registration in the Claude Agent SDK, in both Python and TypeScript, and its default is `undefined`. Hooks are callbacks that run your code on agent events, and `matcher` filters when those callbacks fire. The value it is compared with depends on the event type. For tool-based hooks such as `PreToolUse`, the SDK tests the pattern against the tool name. For `Notification` hooks, it tests the notification type. The matching rules are the same ones that govern matchers in Claude Code settings files.

```python
HookMatcher(matcher="Write|Edit", hooks=[my_callback])
```

Here `my_callback` is a function you define.